Two retailers use the same inventory-forecasting platform built on Claude. For the first, the platform holds the storage bucket. The second retailer holds its own bucket. A developer writing the request router wonders whether both can share one workspace, since both are approved for Enterprise Frontier Safeguards (EFS).

On Claude Platform, who holds the bucket decides the route:

| Request for | Workspace |
| --- | --- |
| The retailer whose bucket the platform holds | The workspace with EFS on |
| The retailer that holds its own bucket | That retailer's linked workspace |

So the router needs to record the bucket holder for each customer and choose the workspace from that. On both routes, each request carries the retailer's user profile ID in the `anthropic-user-profile-id` header.